**Claude Enterprise Analytics dashboard lost emails and summaries**

*Our internal dashboard shows per-user spend and activity from the Claude Enterprise Analytics API. Since we updated the SDK, the email column is blank and the activity panel is empty, yet no request fails. What happened?*

The update most likely moved you to API version `2026-10-21`, the default in newer SDK and `ant` CLI releases. Two Claude Enterprise Analytics fields are removed on that version:

| Response | Removed | Read this |
| --- | --- | --- |
| Per-user usage and cost reports | `actor.email` | `actor.email_address` |
| Activity summaries | `summaries` | `data` |

The API raises no error about the missing fields, which matches what you see. Point the email column at `actor.email_address` and the activity panel at `data`.